**What does CMEK stand for in a Claude workspace, and what should I check before attaching one in production?**

CMEK is another name for a customer-managed key: an encryption key that lives in your own key management service and encrypts your data. If you attach none, Anthropic encrypts the data with an Anthropic-managed key.

Three points matter before you attach it. First, attaching a key is permanent. Second, it turns off some features, so check which ones in advance. Third, a workspace that already serves traffic can need up to a day before the customer-managed key takes effect, so schedule around that delay. On Claude Platform, if the key is revoked or disabled after it has taken effect, requests can keep succeeding for up to an hour, and then requests to the workspace fail.